**We handle Safety Cases on Claude Platform already. What changes when we add Google Cloud?**

Three things differ for Safety Cases, the files that Enterprise Frontier Safeguards (EFS, in beta) produces when automated review finds possible misuse, on Claude Models on Google Cloud (Google managed).

First, bucket paths carry no organization ID: cases land in `gs://YOUR_BUCKET/review-cases/`, and responses go to `gs://YOUR_BUCKET/review-responses/CASE_ID.json`. Second, a case's ID is a UUID and doesn't begin with `rvc_`, so any code that matches on that prefix needs adjusting. Third, the Safety Cases API isn't available there, which means you read cases and save response files in the bucket.